**Quick one: can I get zero data retention with Claude Managed Agents?**

In general, no. Claude Managed Agents (beta) is not eligible for zero data retention, usually shortened to ZDR. There is a single exception: self-hosted Managed Agents under Legacy ZDR.

Read that exception carefully. Self-hosted Managed Agents means running the whole Managed Agents service yourself. It isn't the same as a self-hosted sandbox, where you only run the place in which tools execute, and which doesn't change how long conversation history is kept.

Sessions in Managed Agents are stateful resources. A session's transcript persists until you delete it, so removing a transcript is a step you have to take.